# Add a directory or move the session? A Claude Code decision guide

Claude Code starts with access to the files in the directory where you launched it, and treats that folder as the session's primary working directory. It stays primary until the session moves, as happens with `/cd` or when working in a worktree. When Claude needs a second folder, you choose between widening access and relocating.

**Add the folder when the current project remains the center of the work.** `/add-dir` places the folder alongside the current one. Its files then come under the permission rules of the original working directory: reads need no prompt apart from the network path check, and edits are governed by the current permission mode.

**Move when the other folder is now the project.** `/cd <path>` changes the primary working directory itself. The conversation is kept, the new folder's `CLAUDE.md` loads, and you are prompted to trust the workspace if you haven't worked in it before. Running `--resume` from the new directory afterward finds the session.

**Weigh what a move removes.** Relocating disconnects the old directory's project MCP servers and local-scope MCP servers, along with servers belonging to plugins that aren't enabled after the move. The old directory's additional directories give way to the new directory's. Folders you added for this session through `--add-dir` or `/add-dir` survive the move. If the task still depends on an MCP server from the current project, adding the folder is the choice that avoids the disconnect.

**Limit moves when needed.** `Cd` permission rules restrict which targets `/cd` accepts, or disable them.